How well a fund has performed and what market traction it has, how mature and wide in scope its AI investment strategy is, and how far its portfolio companies have already adopted and integrated Claude all count in Anthropic's assessment of a venture capital firm. Anthropic does not limit itself to these factors and may weigh others when it evaluates partners for the Anthropic VC Partner Program.